Ingrid is a veterinarian who rows on a Concept2 machine, sleeps on an Eight Sleep bed and runs with a Garmin watch. She wants to confirm that her less common equipment is supported, and that a workout sent to her watch by mistake can be taken off again.

The tool list of the athletedata plugin in the Claude marketplace includes these names:

```
concept2_get_result
concept2_get_results
concept2_get_strokes
eight_sleep_get_sleep
garmin_get_activities
apple_calendar_get_events
delete_workout_from_watch
athletedata_subscription_status
```

Three tools carry the `concept2` prefix, named for a single result, multiple results and strokes. Her bed is matched by `eight_sleep_get_sleep` and her runs by `garmin_get_activities`. The mistaken workout is the case for `delete_workout_from_watch`. The last two Ingrid notices are `apple_calendar_get_events`, named for getting Apple Calendar events, and `athletedata_subscription_status`, named for the status of an athletedata subscription.